Someone who forks or adapts Anthropic's plugin for financial advisors has a written set of conventions to follow, but should not count on hearing back from maintainers. An issue or pull request may go unanswered, because the project is a reference implementation without active maintenance or monitoring. Should a pull request be reviewed, the same conventions govern it. They are set out in CONTRIBUTING.md of the GitHub repository anthropics/claude-for-financial-advisors.